**"Validation failed" from `claude plugin validate`. What causes that, and can I ignore it if I just want to try the plugin?**

Ignoring it won't help, because Claude Code reports the same problem when it loads the plugin. The result points to one of these in the plugin's `plugin.json` manifest:

- A type mismatch, where a field holds the wrong kind of value.
- A path that's missing, or one that escapes the plugin root.
- An unknown key inside a `userConfig` option, `channels` entry, `lspServers` config or `monitors` entry.

An unknown field at the top level is a different case: it only produces a warning, and the plugin still loads.